`amount` is a field of the spend limit object returned by Get Spend Limit, a beta organization endpoint of the Claude API. In the example response it is a JSON string rather than a number. It sits beside `currency`, `period` and the boolean `is_enabled`, as this excerpt shows:

```json
{
  "amount": "50000",
  "currency": "USD",
  "is_enabled": true,
  "period": "daily"
}
```

A spend limit is a configured cap on metered spend for one scope and period.